**`managed-mcp.json` and mods**

`managed-mcp.json`, the file that fixes an organization's MCP server set in Claude Code, does not block tools added by mods. When a mod adds tools, Claude Code creates an MCP server for them, and that server is among those that can still load with the file deployed. An administrator who wants to block the tools that users' mods add has to stop user-installed mods from loading.